Suppose a former engineer took notes on a company's model architecture to a competitor, and the company wonders whether a trade secret is involved. The triage would examine secrecy, reasonable measures and misappropriation, and it would add flags for preemption and reverse engineering. No verdict would be given. That scenario is one of the examples in infringement-triage, and the checklist is the skill's trade secret branch, in the ip-legal plugin of Anthropic's claude-for-legal repository.